Capping spending for one person, for a group managed with role-based access controls (RBAC) or for the whole company is possible on Claude Enterprise plans, and the Primary Owner or an Owner sets each cap. No user can go past the company-wide figure, and reaching it cuts off every account, so that number calls for caution even though setting all three is advised. These cascading tiers are the individual, group controls and organization spend limits.